**I've always figured the more I post, the better, so I was going to ask Claude for two posts a day. Will the social-content-engine skill back that?**

Volume is not what it favors. The social-content-engine skill in Anthropic's Small Business plugin advises picking a cadence, or posting rhythm, that the owner can actually sustain, and then holding it. Its argument is that "three good posts a week beats fourteen mediocre ones followed by a three-month silence." Two posts a day is fourteen a week, the number in that warning. According to the skill, the burst followed by silence is the pattern almost every owner arrives with. The test it applies to any schedule is whether you can keep it up.